**Checking a firewall outside the runner VM**

The egress check script, `egress-check.sh`, can also test a firewall that sits outside a Claude Code self-hosted runner's VM, as part of setting up the self-hosted Agent Proxy (public beta). Turn the firewall's outbound rules on for the throwaway VM and run the script there as root. These lines should end in `is blocked`:

- `outside IPv4`
- `outside IPv6`
- `ping to 1.1.1.1`
- `internal upstream`

The `Anthropic API` line should end in `is blocked` too, unless direct API access is open.